# How to get your connector listed in the Claude Connectors Directory

The Connectors Directory is Claude's catalog of connectors. A listing makes your connector discoverable by other people and gives it a review label from Anthropic. It doesn't change the tools your connector exposes.

1. **Work through the connector pre-submission checklist.** This comes before submission.
2. **Submit the connector.** Anthropic scans the submitted server automatically for policy compliance.
3. **Expect Community approval.** By default, Anthropic approves the server as a Community connector, which means it was screened but not reviewed in depth.
4. **Publish it.** After approval, you publish the connector yourself.

Users then see a **Community** label in two places: the directory and their own connectors list at claude.ai/customize/connectors/yours. On the connector's page, Claude explains what the label means.

## Reaching Verified

The other label that a listed connector can carry is Verified, shown as a checkmark next to its name. You can't apply for it, because no separate application exists. Anthropic may escalate listings that are flagged as highly useful to Claude users to Verified review, and that escalation is assessed automatically.

Verified review is higher touch and slower than the default path. Reviewers run a functional test of each tool that the connector offers. A developer whose goal is the checkmark therefore follows the same steps as everyone else: complete the checklist, submit, and publish as Community, after which Anthropic may or may not escalate the listing.